A teammate on a podcast-research tool tidied up the job history, and last month's memory consolidation has vanished from the list. The developer worries that the cleaned-up notes went with it. The job was a dream, the research-preview Claude Managed Agents feature that produces a reorganized memory store, and it was archived.

Archived dreams drop out of default list responses, but they can still be read by ID, for example with `client.beta.dreams.retrieve(dream.id)` in the Python SDK. The action is one-way: no unarchive exists.

The notes are safe, since archiving a dream leaves its output memory store untouched. That separation matters in the other direction too. Archiving the dream does not dispose of an unwanted output store, which the developer manages on its own through the Memory Stores API.